**Surely there's only one `MessageCreateParams` in the Anthropic Java SDK?**

*A teammate says our beta call and our regular call use different classes, yet both files spell it `MessageCreateParams.builder()`. I think he's misreading.*

Your teammate is right. Two classes share that simple name, and the package tells them apart. A beta Messages call, the kind made with `client.beta().messages().create(...)`, imports these:

```java
import com.anthropic.models.beta.messages.BetaMessage;
import com.anthropic.models.beta.messages.MessageCreateParams;
```

A non-beta request imports the other one:

```java
import com.anthropic.models.messages.MessageCreateParams;
```

Compare the import lines at the top of your two files and you should see `beta` in one path and not in the other. The response type is easier to distinguish by eye: the beta call returns `BetaMessage`, while the non-beta call returns `Message`.